**Adding code execution to a Claude API agent's tools**

To test whether code execution changes an agent's cost or pass rate, the Claude Cookbook's "Cost Optimization on the Claude API" notebook (August 9, 2026) appends one more entry to the tools list sent to the Claude API. The agent's own tools, held in the Python list `TOOLS`, stay as they are. The new entry is named `code_execution`, and its type is `code_execution_20260120`:

```python
tools = TOOLS + [{"type": "code_execution_20260120", "name": "code_execution"}]
```